To give Claude account details and contact information during support work, a team adds its CRM in Claude settings. For ticket history and customer context, the tool to add is the team's ticketing system, which the setup guidance calls a support platform. These two pairings are described in the configuration instructions for the Customer Support plugin, one of the plugins that Anthropic publishes in its knowledge-work-plugins repository on GitHub.